Shoppers at an online camera store chat back and forth with an assistant about lenses. When someone asks what aperture means, Claude Opus 5 delivers a full lesson with several caveats, although most shoppers wanted only the gist. The developer needs wording that still allows depth on request.

Claude Opus 5's default user-facing responses are longer than prior Opus models', and a short conciseness instruction is an effective control. This example is written for a user-facing multi-turn product:

```text
Keep responses focused, brief, and concise. Keep disclaimers and caveats short, and spend most of the response on the main answer. When asked to explain something, give a high-level summary unless an in-depth explanation is specifically requested.
```

The three sentences cover overall brevity, the share of space given to caveats, and the default depth of explanations. A shopper who explicitly asks for detail can still get it.